**Slow MCP tool calls moving to the background**

*One of my MCP server's tools takes several minutes. In Claude Code the call seems to drop into the background partway through. Is that deliberate, and can I control when it happens?*

It's deliberate. Claude Code 2.1.212 (July 17, 2026) made MCP (Model Context Protocol) tool calls that run longer than 2 minutes move to the background automatically. The aim was to keep the session usable while a slow tool finishes. You don't need to do anything to get this behavior. To control it, use `CLAUDE_CODE_MCP_AUTO_BACKGROUND_MS`, which does two jobs: it configures the threshold if 2 minutes doesn't suit your tools, and it can disable the automatic move to the background.